**Revalidata Contracts: an overview**

Revalidata Contracts is a plugin in the Claude plugin marketplace, found at claude.com/marketplace/plugins/prism-mcp under the subtitle "Revalidata – Contract Deadline Reader". Its stated purpose is to give an AI agent a contract reader, and its work centers on finding the dates in a contract that matter.

*Documents it reads.* The marketplace listing names seven kinds of document: leases, mortgages, insurance policies, HOA (homeowners association) documents, purchase agreements, construction contracts and loan modifications.

*What it reports.* According to the listing, Revalidata reads the document and lists each deadline and critical date that it finds. An entry has up to three parts:

1. The date itself.
2. What happens if the date is missed.
3. The passage that the date was read from, where one was captured.

The third part is conditional, so an entry may come without a supporting passage.

*Its stated limit.* The listing warns that Revalidata can miss dates. How often this happens is measured, and the results are published at https://revalidata.com/accuracy. A list of deadlines from the plugin therefore covers the dates it found, which may not be every date in the contract.

*How it connects.* Revalidata Contracts runs as a remote MCP (Model Context Protocol) server, meaning a hosted service that offers tools for an AI agent to call. Users sign in through OAuth.